**Troubleshooting: which Google Cloud offering traces Claude Managed Agents with OpenTelemetry?**

*Symptom.* A developer has read that Claude on Google Cloud supports OpenTelemetry tracing of Managed Agents sessions. They expect spans such as `anthropic.session.turn`, which records one agent turn, and a colleague tells them their deployment is not listed for it.

*Likely cause.* Two offerings have nearly the same name, and the words in parentheses matter. Claude Models on Google Cloud (Anthropic managed) has OpenTelemetry available for the Messages API and for Managed Agents, on all models. Claude Models on Google Cloud (Google managed) has it available for the Messages API on all models, with no listing for Managed Agents.

*What to check.*

1. Confirm which offering you use. "Google Cloud" alone does not answer the question; you need to know whether it is Anthropic managed or Google managed.
2. Confirm which API you want traced. For Messages API requests, both offerings are covered and the naming difference has no effect on availability.
3. If the goal is Managed Agents tracing, compare your platform with the three that list it. Those are the Claude API, Claude Platform on AWS and Claude Models on Google Cloud (Anthropic managed).

*Resolution.* On the Google managed offering, plan your tracing around the Messages API. To stay on Google Cloud and trace Managed Agents sessions too, use the Anthropic managed offering, the only Google Cloud option in that group of three.